**We imported a project into Claude Desktop on 3P and its folder shows up on the project, but Claude can't read it in Chat. Shouldn't that just work?**

Not for imported folders. In Claude Desktop on third-party (3P), a Chat conversation reads a folder once the user has added it to the project in Claude Desktop and then started a new conversation. Two kinds of folder have to be added to the project again: one that an import put on the project, and one that was already on the project before Chat could read folders.

So add the folder to the project again, then start a fresh conversation inside that project. Claude's access is read-only, and if your administrator set `allowedWorkspaceFolders`, that list also limits which project folders Claude reads.